A research assistant has company names like "Acme Inc." in her deal list and wonders whether a legal suffix will stop a brand logo from being found.

In S&P Global's funding-digest skill, the `findSimpleIcon` function searches the `simple-icons` npm package in two passes:

```javascript
const si = require('simple-icons');

function findSimpleIcon(companyName) {
    // Try exact match first
    for (const [key, val] of Object.entries(si)) {
        if (!key.startsWith('si') || !val || !val.title) continue;
        if (val.title.toLowerCase() === companyName.toLowerCase()) return val;
    }
    // Try without common suffixes (AI, Inc., Corp.)
    const stripped = companyName.replace(/\s*(AI|Inc\.?|Corp\.?|Ltd\.?)$/i, '').trim();
    if (stripped !== companyName) {
        for (const [key, val] of Object.entries(si)) {
            if (!key.startsWith('si') || !val || !val.title) continue;
            if (val.title.toLowerCase() === stripped.toLowerCase()) return val;
        }
    }
    return null;
}
```

Only exports whose keys start with `si` are considered. The first pass looks for a case-insensitive exact match on `title`. The second strips a trailing AI, Inc., Corp. or Ltd. and tries again, so "Acme Inc." would be retried as "Acme". If neither pass matches, the function returns `null`, and the skill's pipeline draws an initial-based logo instead.